Say a service account called `claude-inference` in the namespace `inference` should act as a user-assigned managed identity when its AKS pods authenticate to the Claude API with Workload Identity Federation. The identity has to trust the cluster's OIDC issuer for that specific account. Read the issuer URL first, then record the trust with `az identity federated-credential create`:

```bash
AKS_OIDC_ISSUER=$(az aks show \
  --resource-group <RESOURCE_GROUP> \
  --name <CLUSTER_NAME> \
  --query oidcIssuerProfile.issuerUrl -o tsv)

az identity federated-credential create \
  --resource-group <RESOURCE_GROUP> \
  --identity-name claude-inference-identity \
  --name claude-inference-aks \
  --issuer "$AKS_OIDC_ISSUER" \
  --subject system:serviceaccount:inference:claude-inference \
  --audience api://AzureADTokenExchange
```